**`valid`, `plugin_errors` and `plugin_warnings`**

`valid` is the overall verdict in a plugin marketplace validation report from the Claude Enterprise Plugins API. It is `true` when `marketplace.json` is well-formed and `plugin_errors` is empty; warnings never turn it `false`. `plugin_errors` holds one `{name, error, error_code}` entry for each plugin a synchronization would skip. `plugin_warnings` holds one `{name, warnings: [{message, error_code}]}` entry for each plugin with warnings. An error entry looks like this:

```json
{
  "name": "deploy-helper",
  "error": "The plugin has a top-level bin/ directory.",
  "error_code": "marketplace_sync_bin_directory_not_allowed"
}
```